**Q: Which env vars does the Zoom RTMS SDK need before it will authenticate?**

Two are required, according to the `zoom-rtms` skill in the partner-built Zoom plugin (GitHub repository anthropics/knowledge-work-plugins). RTMS stands for Realtime Media Streams, Zoom's service for delivering live meeting media to a backend. `ZM_RTMS_CLIENT` holds your Zoom OAuth Client ID, and `ZM_RTMS_SECRET` holds your Zoom OAuth Client Secret:

```bash
ZM_RTMS_CLIENT=your_client_id          # Zoom OAuth Client ID
ZM_RTMS_SECRET=your_client_secret      # Zoom OAuth Client Secret
```

The skill marks only this pair as required for the SDK. The other SDK variables it lists, which cover the webhook server and logging, are optional.